**`generic` platform values for self-hosted Claude Managed Agents**

`generic` is the `platform` value for a Kubernetes cluster that is not GKE, Amazon EKS, or AKS. It pairs with `runtimeClass.name`, which holds the name of a RuntimeClass for gVisor or another sandboxed runtime:

```yaml
platform: generic
runtimeClass:
  name: <your-runtimeclass-name>
```

Both go in `cma-values.yaml`. Self-hosted Claude Managed Agents also requires the upstream Agent Sandbox controller with its extensions and a network plugin that enforces NetworkPolicy on such a cluster. For a complete values file, look in `kubernetes/chart/examples/` in the release archive, which has one for each kind of cluster.